**Walkthrough: adding a first skill file during hill-climbing**

A developer's Claude-powered support app has no skill file yet. In round 2 of `/claude-api hillclimb`, which alternates code changes with runs of a fixed eval, the proposed change is to create one. The draft contains these lines:

```
Be careful when answering customers.
Think step by step.
When a refund request has no order number, ask for it before quoting a policy.
```

The developer had turned on `approve_each_round`, so the diff and a one-line rationale are shown, and nothing is evaluated without a yes. A refusal would be logged as a reverted round with the reason in `change.md`. Here the developer agrees.

Before the edit is applied, it gets a de-fluff pass, which strips platitudes, restated defaults and advice that has no operational content. The first two lines go and the third stays. This pass happens in all rounds, since filler builds up one sensible-sounding sentence at a time.

The file is then created in the real codebase. With no earlier version to compare, the diff is taken against `/dev/null` and stored as `v2/change.patch`, which records the change and makes it easy to undo. Its paths are the repository's own, not those of a scratch copy under `.claude/hillclimb/`, so the developer can apply each hunk directly. The same patch appears in the full report viewer's diff drawer after a click on the variant's row in Summary.

Finally, the finished file is copied whole to `v2/skill.md`, so round 2 can be read later without rebuilding it from patches.